**Telling the metadata endpoint which document to describe**

A value such as `claude_proj_doc_abc123` is a tagged ID for a project document. When requesting that document's metadata from the Claude API compliance endpoint `GET /v1/compliance/apps/projects/documents/{document_id}/metadata`, the ID goes directly into the URL, between `documents/` and `/metadata`. This slot takes a string and is named `document_id`. The endpoint has no other path parameter, so no project ID appears in the path.